The Claude Code Migration Kit's `settings.json`, a file of deny rules that block certain commands for agents during a language migration, follows a set schedule within the kit's six-step process. The human installs it before prompt 03, since Step 2's pilot needs the denies live. It remains active through Step 4, which corresponds to prompt 05. Later, the test denies are re-activated for Step 6's fix loops, in which fixers read failure evidence and only the build daemon re-runs tests.